A solo advisor with ten minutes before a lunch meeting is tired of software that asks permission at every turn, and he wants to know where an automated review of a client's private funds would stop for him. The alts-brief skill in Anthropic's Claude for Financial Advisors plugin is specific about this. Once the client and the grain are known, the grain being the level requested, such as a household, trust or named account, it tells Claude not to ask "should I start?" but to narrate what it is doing and go. The skill's approval gates are the format conversion at the end and the /compliance recommendation. Permission to begin is not one of them. He may still be asked a clarifying question, for example which client he means when several match the name.